Oleg administers developer laptops for a 200-person engineering department. He emailed everyone a recommended Claude Code configuration, and within a week people had changed their copies.

Claude Code's managed settings are meant for his role. `managed-settings.json` holds enterprise-enforced settings. It is a system-level file, kept outside both the project's `.claude/` folder and the user's `~/.claude`, and its location varies by operating system, so Oleg needs the right path for each OS in his fleet.

A developer's own settings files, such as `~/.claude/settings.json`, `.claude/settings.json`, and `.claude/settings.local.json`, can't override managed settings. Values passed with the `--settings` flag can't either. Narrow exceptions to this rule exist, so Oleg should confirm that the keys he depends on aren't among them.